**Update first, then deploy artifact app keys**

Computer use can end up turned off on a Windows machine when an admin adds the device policy (MDM) keys for artifact apps (beta) while an older Claude Desktop that doesn't recognize them is still installed. The way to avoid this is to roll out the update ahead of the keys. Windows needs Claude Desktop version 6.6395.0 or newer, and macOS needs 6.6395.1 or newer.